Managing infrastructure and inter-process communication is real work, and a system that requires both is complex to build and keep running. A team takes that on to get safety and full control of the execution environment while Claude calls tools from code on the team's own infrastructure. The effort is justified where security is critical and Anthropic's managed programmatic tool calling fails to fit the requirements. This option goes by the name self-managed sandboxed execution.